**Why the reply to `wait` is built last**

New calls start first, and only then does Anthropic's Python example loop for async tools reply to a wait call from the same Claude Messages API response. A test run just started therefore counts as running.

```python
case "wait":
    pass  # Answered after every new call has started
```

Ready late results produce "A result arrived." If there are none but calls are still running, the text is "No news. The wait ended after N seconds.", with N the seconds held. Otherwise it is "No call is running." The chosen text, `wait_answer`, becomes the content of the call's `tool_result`.